# Design note: what empty values mean in Claude skill and survey compliance activities

A parser for the Claude API endpoint `GET /v1/compliance/activities` should keep empty values distinct, because their meaning differs by activity type.

On `claude_skill_downloaded`, which records a member's explicit download of a skill's files, `skill_version` names the downloaded version. An unversioned skill leaves it unset, so the parser must not reject such a record.

On `claude_skill_served_version_updated`, which records an update to the version that members get, `to_skill_version` gives the number served afterwards, alongside `trigger` ("library_publish", "manual", "save" or "unspecified") and `scope` ("organization", "personal" or "unspecified"). An unset `from_skill_version` is ambiguous: either the skill had no served version, or the number could not be read. A `from_skill_version` equal to `to_skill_version` means that the version was already being served.

On `claude_skill_security_scan_override_updated`, which records an administrator's allowance of a skill version despite its scan verdict or the revocation of that allowance, a null `skill_id` means that the lookup failed. The record still has `scan_id`, `skill_version` as the security scan reported it, `action` ("allowed", "revoked" or "unspecified") and `revocation_reason` ("admin", "superseded" or "unspecified"). Treat `allowed_at`, `allowed_by_user_id`, `scan` and `skill_name`, the SKILL.md name, as optional.

On `claude_survey_created`, which records the launch of an in-app survey, an empty `audience_departments` or `audience_cost_centers` list means that the survey did not target by that attribute. Entries in those lists are exactly what the organization's identity provider sends through SCIM. `audience_group_ids` holds tagged group IDs such as "rbac_group_01HX...".